An observability engineer at a media company writes a check that raises an alert whenever a telemetry destination in the Claude organization has no workspaces attached. It fires for one destination every night, even though that destination was never limited to chosen workspaces.

The alert is a false alarm caused by how the Claude API's List Telemetry Destination Workspaces endpoint (`GET /v1/organizations/telemetry_destinations/{destination_id}/workspaces`) behaves. A destination whose `workspaces.type` is `all` doesn't have a workspace list, so the endpoint returns an empty page for it. An empty `data` array therefore can mean that the destination has no list at all.

The engineer changes the check so that destinations with `workspaces.type` equal to `all` are skipped, and the emptiness test applies only to destinations that keep a workspace list.